**When the agent's own program is what failed**

Failing code in the program that an agent wrote ends its workflow run with an error, and so does breaking a workflow rule that is not a limit. The Claude Managed Agents beta treats a third case the same way: a thread fails or cannot be created, and the workflow lets that end the run. All three produce this result:

```json
{"type": "error", "error": {"type": "program_error", "message": "..."}}
```